**Switching models in a progress-reminder agent**

An agent running on `claude-opus-5-6` that reminds Claude to report after silent steps might be moved to another model. Eight more IDs are listed for the same pattern: `claude-opus-5-5`, `claude-sonnet-5-6`, `claude-sonnet-5-5`, `claude-mythos-5-2`, `claude-mythos-5-1`, `claude-fable-5-2`, `claude-fable-5-1` and `claude-fable-5`. On Claude Sonnet 5.5, frequent text after tool results can be read as a prompt injection, so reminders need a cap of two or three. All nine models fall under the quiet-agent progress-update pattern and its beta header, `thinking-display-updates-2026-08-18`.